# Annotated listing: a valid Claude Opus 5.6 request and how it can go wrong later

This Python call to the Messages API satisfies the request rules of Claude Opus 5.6:

```python
client = anthropic.Anthropic()

response = client.messages.create(
    model="claude-opus-5-6",
    max_tokens=4096,
    messages=[
        {
            "role": "user",
            "content": "Analyze the trade-offs between microservices and monolithic architectures",
        }
    ],
    output_config={"effort": "medium"},
)
```

**`max_tokens=4096`.** The figure comes from the Claude Opus 5.6 migration guide, whose examples keep output limits low. Reconsider it once the call is part of a real project.

**`output_config`.** Effort sets how much the model thinks. `medium` is already the default on Claude Opus 5.6, and the alternatives are `low`, `high`, `xhigh` and `max`.

**No `thinking` argument.** Code ported from Claude Opus 5, 4.8, 4.7, 4.6, 4.5, 4.1 or Claude Sonnet 5 may add `thinking: {"type": "disabled"}`. That yields a 400 error:

```text
"thinking.type.disabled" is not supported for this model. Use "thinking.type.adaptive" and to minimize thinking, set "output_config.effort" to "low".
```

**Features added afterward.** Each addition can bring another rule into play, whatever model the project used before. The rules concern data retention, `thinking`, conversation history, `tool_choice`, sampling parameters, prefill, the computer use toolset, the advisor model and `fallbacks`, and a breach can end in a 400 error. The advisor tool (beta) is one example: a Sonnet model, a Haiku model or an Opus model before Claude Opus 5 is rejected as the advisor. Supported advisors all encrypt their advice, so code from Claude Opus 4.8, 4.7, 4.6 or Claude Sonnet 5 that reads that text has to change.